**Suggested Connectors**

Suggested Connectors are recommendations that Claude shows inside a chat when a connector is relevant to the task the user is working on. A connector is an MCP server that links Claude to an app or service. Every entry in the Connectors Directory, the catalog shared by the Claude products, is included automatically, so being listed in the directory is what makes a connector eligible to be suggested.